`IMeetingSmartSummaryController` is a deprecated controller in the Zoom Windows Meeting SDK. The singleton hierarchy guide in the partner-built Zoom plugin, published in Anthropic's knowledge-work-plugins repository, lists it in a table of deprecated controllers and helpers and tells developers to use `IMeetingAICompanionController` in its place. The guide's quick reference reaches the AI Companion feature from the meeting service with a single getter call.

```
Deprecated:   IMeetingSmartSummaryController
Replacement:  IMeetingAICompanionController
Path:         IMeetingService → GetMeetingAICompanionController()
```